The Video SDK iOS 5-Minute Preflight Runbook, part of the partner-built Zoom plugin for Claude in Anthropic's knowledge-work-plugins repository, carries a warning about naming: "SDK/API names can drift by version". For that reason it tells developers of Zoom Video SDK iOS integrations to validate the current names against the docs or the raw docs before release.